Replacing an `owner/*` entry with individual names is how you remove one covered repository from a Claude Tag Bundle. The `owner/*` form covers everything Claude's GitHub App reaches in that GitHub organization, so you list the repositories to keep in its place. The Claude Tag API (beta, Claude Enterprise only) treats those names as additions, which organizations with restricted changes can't make. Afterward, repositories that the App reaches later are no longer covered by the list.